**`/cd` path suggestions in Claude Code**

`/cd` gained directory path suggestions in Claude Code 2.1.206, released July 9, 2026. The addition matched the behavior that `/add-dir` already had, so both commands offered directory paths from that version onward. You can confirm that your installation is 2.1.206 or newer by running `claude --version`.